Using an Agent Skills feature that is still in beta on the Claude API means passing its beta name, and the SDK's beta Skills namespace, `client.beta.skills`, takes such names. This holds on releases that have stopped sending `skills-2025-10-02`, including Java SDK 2.59.0, Go SDK 1.68.0, and C# SDK 12.44.0 onward. Java code supplies the name with `.addBeta()`, Rust with `.add_beta()`, Go and C# with `Betas`, and the remaining SDKs with `betas`.